Priyanka manages the office of a veterinary group where several staff members send contracts through Docusign. She asks whether a Claude add-on for contracts deals only with documents, or whether it also has anything for looking up the people and the account involved.

It has both. The Docusign plugin for Claude, listed in the Claude marketplace, includes four user and account tools:

```
getUserInfo
getUser
getUsers
getAccount
```

Three of the names refer to users, with `getUser` in the singular and `getUsers` in the plural, and the fourth, `getAccount`, refers to the account. All four begin with "get". They are the first four entries among the 24 tools on the plugin's page at claude.com/marketplace/plugins/docusign, ahead of the tools for envelopes, agreements and workflows. The listing gives the names without parameters.